`/memory` is the Claude Code command that opens `CLAUDE.md`, the markdown file of standing instructions, so you can edit it directly during a session. There is also a conversational route: ask Claude to "remember" a rule, and it appends that rule to the right `CLAUDE.md` for you. Either method lets you add to the file mid-session.